# Decision guide: which Zoom Phone write scope lists the API you need?

These questions draw on the classic OAuth scopes reference in the Zoom plugin's oauth skill (anthropics/knowledge-work-plugins, `partner-built/zoom-plugin`). It pairs each scope, meaning a named permission, with its associated APIs. The two candidates are `phone:write`, for "your phone information", and `phone:write:admin`, for "all users' phone information".

**Does the app send texts or faxes?** `phone:write` is associated with "Post SMS message", "Send fax" and "Upload fax file".

**Does it adjust audio, line keys or caller ID?** `phone:write` lists these as well: audio items (add, update, delete, and add for text-to-speech conversion), batch updates and deletion of line key settings, and adding or removing users' customized outbound caller ID numbers.

**Does it block inbound calls?** The level matters here. An extension's inbound block rule can be added or deleted under `phone:write`. An account's inbound block rules, creating or updating a blocked list, and marking a number as blocked for all extensions are `phone:write:admin` entries.

**Does it control outbound calling?** Updates to outbound calling countries or regions, and to exception rules, are listed under `phone:write:admin` at the account, site, common area and user levels.

**Does it administer the account?** Phone account settings, user and group policies, phone roles with their members and targets, and "Batch add users" belong to `phone:write:admin`. So do setting templates, alert settings, external contacts and directory backup routing rules.

**Is the API on both lists?** That is common for user-level APIs. "Send fax", "Update a user's profile", "Assign calling plan to a user", "Delete a call recording" and "Add an extension's inbound block rule" are among the entries listed under both scopes.